An operations analyst, Renée, wants to see which memories in a store are getting close to the size ceiling. She would like to check without pulling down all the text.

The `anthropic_beta_memories` data source of the Anthropic Terraform provider (public beta) returns two relevant fields on each entry of its `items` list. `content` is the memory's UTF-8 text, with a maximum size of 100 kB (102,400 bytes); it is `null` when the response uses `view=basic`, the default. `content_size_bytes` is the size of that content in UTF-8 bytes, and it is set regardless of `view`.

```hcl
data "anthropic_beta_memories" "sizes" {
  memory_store_id = "memstore_..."
  view            = "basic"
}
```

Renée can keep the basic view and compare each `content_size_bytes` with 102,400. She switches to `view = "full"` only when she needs the text itself.